**Q: Won't putting a local MCP server in Docker break stdio? I assumed my client had to talk to the process directly.**

Nothing breaks. With the stdio transport, a Model Context Protocol (MCP) client exchanges messages with the server over stdin and stdout, and it uses a container's stdin and stdout in exactly the same way as those of a bare process. A container, for example with Docker or Podman, is the recommended baseline for third-party servers running on your own machine. Leave out every volume mount that the server doesn't need. When you're unsure how to set things up, give every third-party server a container whose only mount is the directory it is supposed to work on.